**I'm curious about the thinking behind it. Why did Anthropic bring out Research and the Google Workspace connection for Claude at the same time? Was there some bigger plan?**

Anthropic tied both features to a vision that it had introduced earlier in 2025: Claude as a collaborative partner "that delivers hours of work in minutes." In the April 15, 2025 announcement, the company said it was pursuing that vision in two ways. One was widening the context that Claude has access to, and the other was widening the kinds of outputs people can generate with Claude for personal and professional work. Research, which searches the web and a user's work context, and the Google Workspace integration, which links email, calendar and documents, were the new steps in that direction.